# Decision guide: which action fits each error card in a Claude Desktop SSH session

In an SSH session, Claude Desktop works with Claude Code on a remote machine. An error card can interrupt the session, and some of its buttons have consequences that can't be reversed. Choose by the card's title.

**`Session was interrupted`.** The session stopped, for example because the remote Claude Code process ended. Select **Try again** or send `continue`. The exception is a card that tells you to send your message again, in which case do that.

**`<host> doesn’t have this conversation`.** Claude Code couldn't find the saved history, which by default lives under `~/.claude/projects/` on the remote machine. To keep the conversation, restore that folder if it's missing for your SSH user (mounting the home directory is one way) and select **Try again**. Pick **Start fresh** only if you can give up the earlier conversation, since the session can't return to it.

**`Lost connection to Claude Code on <host>`.** Desktop can't tell whether the remote work is still in progress, and **Continue here anyway** can make Claude Code repeat it. If a second run would do harm, check on the machine whether the work finished. Avoid `claude --resume` for that conversation there, because its process may still be running.

**`Couldn’t access this folder`, or `Couldn’t open this path` while browsing, on a macOS remote machine.** macOS can shut SSH logins out of folders under `~/Desktop`, `~/Documents` and `~/Downloads`. Move the project elsewhere in your home directory. The broader option is for that Mac's administrator to turn on **Allow full disk access for remote users** under **System Settings > General > Sharing > Remote Login**, which opens the disk to every remote user.

If a card keeps returning, get Desktop's logs.